A small manufacturer builds classroom video recorders with compiled GPLv3 software inside. The owner wants to settle the matter of code at the time of sale by putting something in the box.

Section 6 of GPLv3 permits conveying a covered work in object code form (any non-source form) under the terms of sections 4 and 5, provided the machine-readable Corresponding Source is also conveyed under the license in one of the ways it lists. Corresponding Source is the source code needed to generate, install, run and modify the work.

Option 6(a) fits her plan. The object code ships in, or embodied in, a physical product, which can be a physical distribution medium, accompanied by the Corresponding Source fixed on a durable physical medium customarily used for software interchange. The anthropics/skills repository includes this license in `THIRD_PARTY_NOTICES.md`, where it applies to FFmpeg 7.0.2.